**I'm fairly new to artifacts in Claude Code. What does a Markdown file look like once it's published, and can a session keep track of several artifacts?**

As of Claude Code 2.1.271, a Markdown file published as an artifact renders as a styled document page. It gets a title header, document typography and syntax-highlighted code. On your second question, a session can watch published artifacts for republishes made elsewhere, meaning outside that session. Claude Code 2.1.271 raised the number a session can watch at once to 10, up from the earlier limit of 5.